Dmitri's deploy script reads an API token from a file. He runs it in Claude Code's sandbox on Linux and wants the requests to succeed without sandboxed commands reading the real token.

Masking for sandbox credential files does this. Claude Code 2.1.221 (August 4, 2026) added the option on Linux and WSL:

```
mode: "mask"
```

Sandboxed commands then read a sentinel copy, a stand-in for the real content, and the sandbox proxy substitutes the real value on egress, as traffic leaves. The sentinel can replace the whole file or only the spans captured by an `extract` regex, which suits a file that mixes a token with ordinary settings.

His teammate on a Mac gets a different result: on macOS, file masking falls back to `deny`.